**`GET /v1/organizations/spend_limit_increase_requests` in the Claude Enterprise Admin API**

This endpoint lists the requests that members have submitted for a higher spend limit, ordered by `created_at` descending so the most recent come first. The response holds a `data` array of SpendLimitIncreaseRequest objects and a `next_page` cursor, which is null when no pages remain. Requests whose requester is no longer a member of the organization are excluded. It requires the `read:spend_limits` scope. The Claude Enterprise Admin API is in public beta for Enterprise plans with usage credits enabled.